**Q: How much time did Claude save the Tahoe Lead Removal Project?**

Anthropic's case study puts it in terms of weeks versus months. It says the group built its comprehensive research foundation with Claude in weeks. The work of analyzing the historical Bell Systems documents and preparing comprehensive permit applications for removing lead cables from Lake Tahoe would, by the case study's account, have taken months to do manually. Paying outside help was not a practical route either, since the case study says hiring professionals for that work would have been prohibitively expensive.